Ingrid has two Claude Code sessions open on her workstation, one for an API and one for its web client. She types file paths by hand, often with typos, and carries notes between the two windows herself.

The `@` character helps with both chores. Typing `@` in the Claude Code prompt triggers file path autocomplete, so she picks a path from suggestions and avoids spelling it out.

In sessions with cross-session messaging, the same character can point at another session. Once she types at least one letter after the `@`, Claude Code also suggests her other live sessions on this machine. She selects the web client session and tells Claude to message it. Session suggestions require Claude Code v2.1.232 or later, and they cover live sessions on the same machine.